MCP Apps are interactive widgets that some connectors return. Claude Desktop on 3P renders the widget in place of a plain-text tool result, and each one loads in a sandboxed iframe on `*.claudemcpcontent.com`. Showing them takes two things: `disableNonessentialServices` stays unset or `false`, and the organization's perimeter firewall allows the widget hosts. Setting `disableNonessentialServices` to `true` blocks `*.claudemcpcontent.com`, so the conversation shows an error in place of the widget.